An identity administrator at a chemicals company is creating an "Analyst" role, and its first members can't run Claude Science analyses on their laptops.

In an Enterprise organization that uses custom roles, each role needs permissions turned on in addition to the organization's Claude Science settings. Which ones depends on how the code should run.

For running code on a member's own computer, the role needs a single permission, **Local code execution**.

Running directly on a Mac, Windows PC, or Linux computer, which gives less protection for files, takes four:

- **Local code execution**
- **Claude Code**
- **Claude Code cloud sessions**
- **Claude Code remote control**

The administrator manages roles at claude.ai/admin-settings/roles. Running code directly isn't available to some organizations, including HIPAA organizations.